**Q: I'm new to this, so sorry if it's basic. Which tools in the TikTok for Business plugin for Claude deal with audiences, creative material and making an ad?**

Six of the 24 tools on the plugin's Claude marketplace listing fall into those groups. For audiences, TikTok for Business lists `dmp_custom_audience_list_get` and `dmp_saved_audience_list_get`. The creative tools are `creative_portfolio_list_get`, `file_image_ad_search` and `file_music_get`. Ad creation is covered by `smart_plus_ad_create`, the only listed tool whose name ends in `_create`. The listing names audience configuration and creative operations as two of the plugin's four core advertising functions, the others being campaign management and performance reporting.